The consent step of HealthEx setup, which follows identity verification, contains two authorizations. The first allows HealthEx to access the user's health records on their behalf for up to 1 year. The second allows Claude to connect to that data for up to 1 year in any conversation that accesses the HealthEx MCP server. The user can withdraw consent or disconnect the HealthEx connector at any time. This connector is available to Claude Pro, Max, and Ultra users in the United States.